A market sizing/TAM (total addressable market) slide, according to the Content Mapping Reference of the pitch-deck skill in Anthropic's Pitch Agent plugin (repository anthropics/financial-services), typically shows current market size with its year, growth as a CAGR (compound annual growth rate) with its period, a future projection with its target year, a source-by-source breakdown table, consensus/summary figures and key takeaways. Each data point needs a source citation. The example column headers are `Source | [Base Year] Size | CAGR | [Target Year] Projection`.